Mock job interviews in a career-prep app move through stages: small talk, technical questions, then salary negotiation. To change stage, the developer pastes "INSTRUCTION: start the technical round" into the candidate's own message, which mixes the app's directions with the user's words.

Claude Opus 4.8 has a dedicated place for such directions. Mid-conversation system messages, launched on May 28, 2026, let a developer put an entry with `role: "system"` inside the `messages` array of a Messages API request, following a user turn. The interview app can add its stage change as a separate system entry after the candidate's reply. The launch required no beta header. The entries were subject to placement rules, so the developer should check those rules before choosing a position. They also preserved prompt cache hits when instructions changed during a long-running session.